**How do I know whether the top-line score from our Claude API eval is clean? What failure paths should I trace in the runner?**

Trace six paths through the runner's code:

1. a timeout
2. an API or rate-limit error that remains after retries
3. output that can't be parsed
4. a response cut off at `max_tokens`
5. a tool that threw
6. a grader that itself failed

For each one, see what ends up in the score. If any is silently scored and mixed in with real answers, the headline number is contaminated. The direction makes no difference: a silent 0 pulls the score down and a silent pass pushes it up, and both report a non-model failure as a model result.